Marcus manages developer tooling at an insurance company on a Claude Enterprise plan. He has heard that Claude Code configurations can now differ by team, and he worries that his developers' setup will shift overnight, or that trying the new approach will be a one-way move.

Neither worry applies. Group-based Claude Code settings let Enterprise organizations give each group its own server-managed settings instead of one organization-wide configuration, but nothing changes until an Owner or Primary Owner switches to group-based configurations. Until one of them makes that switch, the company's Claude Code settings stay as they are. The switch can also be undone: an Owner or Primary Owner can switch back afterward. If Marcus holds neither role, he needs someone who does to make the change in either direction.